**How anthropic-sdk-typescript mixes generated and hand-written code**

The anthropics/anthropic-sdk-typescript repository is mostly generated from the OpenAPI spec, with hand-written code sitting on top. Generated files carry no marker comment, and many of them contain hand-written methods, imports and whole blocks. A file's location therefore doesn't reveal who owns a given line. This is explained in its CLAUDE.md under "Rules every generated repository shares," rules that the file says don't depend on the language and that the SDKs for this API in other languages carry in the same text.